If a coordinator agent in Claude Managed Agents (beta) delegates work to four subagents and each of them may ask for a tool approval, the application still reads only one stream. Approval requests and custom tool requests raised in any subagent's thread are copied onto the primary thread, so they show up on the session stream. To learn which subagent is asking, for example to label an approval prompt, the application reads the event's `session_thread_id`, which identifies the originating thread. This mechanism is called cross-posting.